The head of operations at a growing agency is weighing whether a design plugin for Claude would work for twelve people or only for a lone user. He wants common starting points for recurring work, a way to control who sees what, and colleagues working on a design together. Moda's listing in the Claude marketplace speaks to each point. It says work can be organized with "team templates, sharing and permissions, and realtime collaboration." On adoption, the listing claims that Moda is "Trusted by thousands of teams, from small businesses to large enterprises." That figure is the listing's own claim about the product. The three features it names match his three questions in order: shared starting points, access control, and working together live.